A developer who wants a particular result from a current Claude model should write that result into the prompt. When carrying prompts over from earlier Claude generations, spell out exactly what the output should contain and how Claude should behave. This migration practice is called being specific about the behavior you want, and it applies to current models, including Claude 4.6 and later models and Claude Haiku 4.5.